**Getting faster output tokens from a Managed Agents agent**

Significantly faster output token generation is available to agents in Claude Managed Agents (beta) in exchange for premium pricing. Only some models support it, and pairing it with one that does not causes the `POST /v1/agents` request to be rejected when the agent is being created. An agent that does not ask for it runs in `standard` mode. The option is `"speed": "fast"`, placed next to `id` inside the `model` config object of the Create Agent body.